An auction house's catalogue writer sends its Claude calls through an internal gateway. After an update, the gateway adds a beta header and re-serializes JSON with sorted keys. Attempts to finish a half-written `claude-mythos-5` lot description now return a 400 with `resumption_request_changed`.

Either gateway change could be the cause. In Resumable Messages (beta, header `resumption-2026-10-08`), a resuming request has to stay within what its resumption token allows. The code appears when a field, a beta header, the user profile or a block differs from that. A change in key order can count as a difference too. A `max_tokens` value that is too low triggers the same code.

The token itself is kept. The team corrects whatever differs, or raises `max_tokens` if that is the problem, and sends the request with the same token.